A project maintainer dislikes bots that repeat the same complaint three times with no evidence. Before she lets an automated reviewer write on her pull requests, she checks how Anthropic's code-review plugin (anthropics/claude-plugins-official) posts its findings.

When `/code-review` is run with `--comment` and issues were found, Claude is first told to create a list of all the comments it plans to leave. That list is only for Claude to make sure it is comfortable with the comments, and it is not posted anywhere. The next step posts inline comments through the MCP tool `mcp__github_inline_comment__create_inline_comment` with `confirmed: true`.

Two rules address her complaint. One reads "Only post ONE comment per unique issue. Do not post duplicate comments." The other requires each issue to be cited and linked in the inline comment, so a comment that refers to a CLAUDE.md guideline file must include a link to it.